OpenTelemetry tracing for Claude, which records Messages API requests, tool uses, and Managed Agents sessions as traces in an observability platform, places no limit on model choice, because every model supports it. The variable is the platform. All seven listed platforms show the Messages API as traceable, whereas Managed Agents is shown for the Claude API, Claude Platform on AWS, and Claude Models on Google Cloud (Anthropic managed) only. Picking `claude-sonnet-5-6` or `claude-fable-5-2` does not change which APIs are listed.